**Identifying a Skill version in the beta Skills namespace**

A Unix timestamp in a field called `version` used to be part of a Skill version in the Anthropic TypeScript SDK's beta Skills namespace. Release 0.122.0 of 2026-08-27 dropped that field, and a version was then addressed by an `id` of the form `skver_…`. On the Skill object `BetaSkill`, `latest_version` turned into `latest_version_id`, and `display_title` turned into `display_name`, a rename that `SkillCreateParams` shared. The `Version*Response` types were retired in favor of `BetaSkillVersion` and `BetaDeletedSkillVersion`.